**Ownership and scope in enterprise agent projects**

The infrastructure around an enterprise agent usually belongs to several teams. Anthropic's article "Don't let infrastructure slow down your agent build" (Alexander Bricken, December 14, 2026) therefore suggests a simple four-way split of ownership. The team building the agent owns the evaluation harness, which runs and scores test cases, and the observability platform, which holds run transcripts. System owners own the MCP servers in front of their systems and the capacity behind them. Access and retention belong to security and data governance. The test set, and the expert time needed to review results, belong to the business.

These owners answer for outcomes that the article frames as production-readiness questions. Some concern evals: whether the agent can read realistic data without touching prod, whether a test case has identical inputs a week later, whether someone besides the author can start a full run, and whether experts know how many cases to write, in what format and by when. Others concern deployment: whether switching to production changes the agent, whether an approved deployment place has a reviewed network policy, whether security and compliance requirements are written down, whether a failed case's transcript and agent version can be found, and how much agent traffic each live system can handle.

Some projects need less up front. The article's examples are a use case whose worth is undecided, a single model call with no tools, an agent that only reads static documents, and an early win with low security and compliance risks. It recommends putting value ahead of a holistic system for all use cases. When one customer asked for help with agent platform infrastructure, Anthropic agreed with it to choose a few real use cases first, to decide and validate the platform work.